**Worked example: following one tutoring chat across the compaction threshold**

A student has worked through a physics course with Claude Opus 5.6 in a single chat. The app calls the Messages API with threshold compaction, a beta feature in which ordinary requests carry a token threshold and the API summarizes older context mid-request once input tokens reach it. Every turn runs this Python SDK code:

```python
messages.append({"role": "user", "content": student_question})

response = client.beta.messages.create(
    betas=["compact-2026-01-12"],
    model="claude-opus-5-6",
    max_tokens=16000,
    messages=messages,
    context_management={"edits": [{"type": "compact_20260112"}]},
)

messages.append({"role": "assistant", "content": response.content})
```

The `compact_20260112` entry in `context_management.edits` is the opt-in. It sets no trigger of its own, so the default of 150,000 input tokens applies.

**A turn at 120,000 input tokens.** The threshold has not been reached, and no summary is written.

**A turn at 152,000 input tokens.** Four things happen on the server within this one request. The API detects that the input has reached the trigger, generates a summary of the conversation, places that summary in a `compaction` block, and continues the response using the compacted context. The last line of the code stores the whole of `response.content`, which keeps the `compaction` block in the history.

**The following turn.** The app sends `messages` as usual. The API automatically drops every content block that precedes the `compaction` block and picks up the conversation from the summary, so the app never has to delete old turns for compaction to take effect.